When a customer stops responding, the estimator has two deliberate choices: quote the RFQ (request for quotation) with exclusions, or drop it. To put that choice in front of them, an unanswered inquiry is brought up as stale after a configurable interval, together with its provisional recommendation and its unanswered questions. Inquiries that were declined earlier are left out and never appear as stale. This behavior is specified by `customer-inquiry-intake`, a skill in Anthropic's Claude for Manufacturing plugin.